**Q: Compliance API, listing projects. How do I restrict by date range?**

Use the optional `created_at` and `updated_at` query objects on `GET /v1/compliance/apps/projects`, the List projects endpoint. The first filters on when a project was created and the second on when it was updated. Both objects accept the same four optional comparisons:

- `gt`: after the given time
- `gte`: at or after the given time
- `lt`: before the given time
- `lte`: at or before the given time

Each value is an RFC 3339 date-time string, such as `2025-06-01T10:00:00Z`. For projects created during June 2025, set `created_at.gte` to `2025-06-01T00:00:00Z` and `created_at.lt` to `2025-07-01T00:00:00Z`. Keep in mind that a project can join the list with earlier timestamps, and you list those by omitting the time filters.